A language-tutoring app switches its client from hosted Claude Managed Agents to a new self-hosted server and keeps its configuration file of agent and memory store IDs unchanged. The server doesn't know any of them, and the developer goes looking for a way to copy everything across, including last term's lesson sessions.

No such import exists. A self-hosted Claude Managed Agents server has its own database and starts empty, and it can't import resources or past sessions from the hosted service.

The developer creates the app's agents, skills, vault credentials, and memory stores again on the new server, then updates the IDs in the client to match the new resources. Last term's sessions won't be on the self-hosted server, so the app shouldn't look for them there.